Right after a subtitle-cleanup tool switches to Claude Opus 5.6, every request fails with a 400 error. The developer tries the cheapest setting, then the highest, and the failure persists. The old code turned reasoning off to keep things quick.

The cause is `thinking: {"type": "disabled"}`. Adaptive thinking is always on in Claude Opus 5.6, and sending that value returns a 400 error at every effort level. The fix is to omit the `thinking` field (`Thinking` in C# and Go). Effort, set with `output_config.effort`, then serves as the main control for how much the model thinks. In Python:

```python
client = anthropic.Anthropic()

response = client.messages.create(
    model="claude-opus-5-6",
    max_tokens=4096,
    messages=[{"role": "user", "content": "Fix the punctuation in these subtitles: ..."}],
    output_config={"effort": "medium"},
)
```

`medium` is the default and starting point, and `low` fits where quality holds. Thinking counts toward `max_tokens`.